Seeing `None` on a documented response field in the Anthropic Python SDK doesn't reveal what the Claude API sent. An explicit `null` and an omitted field both give that value. Take `stop_sequence` on a message: to learn which case occurred, look for the field's name in the response's `model_fields_set`. Finding it there alongside a `None` value means `null` was returned, while not finding it means the field was left out.

```python
from anthropic import Anthropic

client = Anthropic()

response = client.messages.create(
    model="claude-opus-5-6",
    max_tokens=1024,
    messages=[{"role": "user", "content": "Hello, Claude"}],
)
if response.stop_sequence is None:
    if "stop_sequence" in response.model_fields_set:
        print("null")
    else:
        print("missing")
```